**What should I check before running `mcp-publisher login http` again?**

*My HTTP login to the MCP Registry failed. Where do I start?*

Test the well-known endpoint first. The official MCP Registry (in preview) fetches your proof record from `/.well-known/mcp-registry-auth`, and that endpoint has to meet every condition:

- The request is `GET https://<domain>/.well-known/mcp-registry-auth` with `Accept: text/plain` and `User-Agent: mcp-registry/1.0`.
- The status must be `200 OK`. Redirects are not followed, so a `3xx` fails.
- The body is the proof record, at most 4096 bytes.
- The whole request has 10 seconds.
- The address must be public and reachable from Google Cloud.

Reproduce the request, ideally from another network:

```bash
curl -sS -o - -w '\n%{http_code}\n' \
  -H 'Accept: text/plain' \
  -A 'mcp-registry/1.0' \
  https://example.com/.well-known/mcp-registry-auth
```